A help-desk product's agent is supposed to look up tickets through an MCP server. The server is declared on the agent and a login is stored, yet the calls fail to authenticate. The developer has regenerated the secret twice without any change.

In Claude Managed Agents (beta), the stored login is a vault credential, supplied through the `vault_ids` passed at session creation. The credential is matched to a server by URL. When calls fail to authenticate after the server is declared, confirm that the credential's `mcp_server_url` refers to the same server as the agent's `mcp_servers[].url`.

Here the developer compared the two values and found the credential still named a staging subdomain while the agent named production. A different subdomain prevents a match, so both fields need to point to the same server.